**I call Anthropic's reporting endpoints through a small hand-written HTTP wrapper. What's the minimum edit to point it at the Usage and Cost Analytics API?**

Change the path and add one header. The Usage and Cost Analytics API is in beta, so every request needs `anthropic-beta: analytics-usage-cost-2026-08-24`, which the legacy `/v1/organizations/usage_report/messages` and `/v1/organizations/cost_report` endpoints never required. Keep sending the same credential and `anthropic-version` header. The names `starting_at` and `ending_at`, the `[]` suffix on array parameters, the pagination field names, and the token and cost field names are also unchanged. The response layout and several other parameters do differ, so your parsing code needs work as well.

```bash
curl --globoff "https://api.anthropic.com/v1/organizations/analytics/usage?\
starting_at=2026-09-01T00:00:00Z&\
ending_at=2026-09-08T00:00:00Z&\
group_by[]=model" \
  -H "anthropic-version: 2026-10-21" \
  -H "anthropic-beta: analytics-usage-cost-2026-08-24" \
  -H "x-api-key: $ANTHROPIC_API_KEY"
```